**Where can I see how much Claude Code Review is being used across my whole org?**

Open claude.ai/analytics/code-review. That page is the analytics dashboard for Code Review, the Claude Code feature that reviews pull requests, and it reports activity across your organization. It shows daily counts of reviewed pull requests, daily counts of findings by severity level, the number of review comments auto-resolved after developers addressed them, spend so far this month, and a breakdown by repository.

Be careful with the dollar figures there. Cost numbers in analytics can differ from your invoice, so refer to your Anthropic bill when you need invoice-accurate spend. Spend limits are set elsewhere: the organization-wide monthly limit for the Claude Code Review service is configured at claude.ai/admin-settings/usage.